**How to build the webhook side of a distributed Zoom meeting system**

These steps follow the Zoom plugin's reference on distributed meeting creation and event processing with fallbacks, found under `partner-built/zoom-plugin` in anthropics/knowledge-work-plugins.

**1. Keep the raw request body.** Zoom webhook signature verification requires the body as it arrived, before JSON parsing. In Express, capture it with the `verify` hook:

```ts
app.use(express.json({
  verify: (req: any, _res, buf) => {
    req.rawBody = buf.toString('utf8');
  },
}));
```

**2. Hold no state in the ingress tier.** Webhook ingress is the service that receives Zoom's event calls. The reference advises keeping it stateless, which makes horizontal autoscaling safe behind L4/L7 load balancers.

**3. Cap consumer concurrency.** Set limits on how many messages queue consumers handle at once, so that downstream Zoom API quotas are protected.

**4. Choose a partition key.** Split the command and event streams by `meetingId` or `hostUserId`. With either key, every update for one meeting reaches the same consumer shard.

**5. Add a poller for events that never arrive.** The projected state is the meeting record built from webhook events, and `reconcileMeetingState(meetingId, hostUserId, deps)` repairs it from the REST API. It gets a bearer token from the token broker and requests `https://api.zoom.us/v2/meetings/{meetingId}`. A response that is not OK makes it return with nothing changed. On success it merges and saves:

```ts
const merged = {
  ...projected,
  status: apiState.status || projected.status,
  topic: apiState.topic || projected.topic,
  hostId: hostUserId,
  reconciledAt: Date.now(),
};
await deps.stateStore.put(meetingId, merged);
```

Values from Zoom take precedence for `status` and `topic`, and the projected values survive when Zoom supplies none.